An operations lead at a web design studio keeps the list of tools that the team uses. A colleague has asked to add a competitor ad research plugin to Claude, and he wants to know who is behind it and where to file it.

The Claude marketplace page for Ad Library by Markifact answers both points. It names Markifact as the maker and shows the developer tier as Verified. The marketplace explains the label this way: "Verified plugins come from developers whose identity Anthropic has verified." The statement is about the developer's identity, which is the thing he wanted confirmed. For filing, the page places Ad Library by Markifact in two categories, Marketing and Websites, and he can record those next to the maker's name and tier.